**Resumption token: lifetime and size**

The resumption token of Resumable Messages (beta, header `resumption-2026-10-08`) lets a new Claude API request continue an unfinished turn, and it is bound by limits on how long it lives and how large it is. Sending an expired token produces a 400 `invalid_request_error` with `resumption_token_unusable` in `error.details.error_code`. That same code also appears when the request is outside the token's scope or the API can't use the token. The API returns the error and does not start the turn over.